Watching, sending and looking back are three tasks that a Python SDK client performs on a Claude Managed Agents session (beta), and each one maps to a method whose first argument is the session ID.

| Task | Call |
| --- | --- |
| Receive live events inside a `with` block | `client.beta.sessions.events.stream(session.id)` |
| Deliver a list of events to the session | `client.beta.sessions.events.send(session.id, events=[...])` |
| Retrieve the events recorded so far | `client.beta.sessions.events.list(session.id)` |

The streaming call works as a context manager, typically written with `as stream` so that the code can iterate over incoming events.